To find out whether a customer-managed encryption key (CMEK) is valid on Claude Platform on AWS, attach it to a workspace: the attach step is what performs the check. A setup script for this platform shouldn't include a separate call to an external-key validate endpoint, as AWS organizations have none. Teams that prefer not to script the work can do registration and attachment in the Claude Console.